An MCP request crossing an MCP tunnel on Claude Platform, a research preview feature, is ciphertext while it passes the tunnel edge (Cloudflare's edge servers) and is still ciphertext at cloudflared, even though that connector runs inside your network. The payload stays protected by inner TLS, a session that Anthropic's back end opens through both of them. Decryption happens one hop after cloudflared, where inner TLS ends, and the component at that point is the proxy.